**I switch between two accounts and keep seeing "This session belongs to another account" in Claude Code. It's just a nag, so can I kill it from the repo's settings?**

You can turn it off, but not from there. Setting `CLAUDE_CODE_DISABLE_ACCOUNT_DIALOG` to `1` disables the dialog on Claude Code v2.1.337 or later, and Claude Code ignores the variable in project and local settings. Your shell is one place that works:

```bash
export CLAUDE_CODE_DISABLE_ACCOUNT_DIALOG="1"
claude
```

The dialog is more than a nag. When you continue a session started under another account or organization, your current account receives that session's history, including the contents of files Claude read.